A support engineer is building an internal dashboard that shows the transcription jobs her team has sent to Zoom. She wants to narrow the view by job state and fetch a long history a piece at a time.

The Zoom AI Services Scribe API handles this with its list endpoint, whose operation ID is `listBatchJobs`:

```
GET /aiservices/scribe/jobs
```

According to the Scribe API reference in the Zoom plugin for Claude, it accepts three query parameters: `state`, `page_size` and `next_page_token`. The response has two keys, `jobs` and `next_page_token`. She uses `state` for the dashboard's filter and `page_size` for the size of each page. Since `next_page_token` is both a response key and a query parameter, she passes the token from one response into the following request to continue through the list.